**Briefing for MCP Server Authors: How Evaluation Questions Pressure Your Tools**

This briefing summarizes part of the MCP Server Evaluation Guide from the mcp-builder skill in Anthropic's anthropics/skills repository. It covers the parts that bear on the tools an MCP server offers to LLMs.

**The standard.** According to the guide, comprehensive or well-made tool implementation is not the measure of a server's quality. The measure is whether input/output schemas, docstrings/descriptions and functionality let an LLM, given no other context and access only to the server, answer questions that are both realistic and difficult.

**Return values.** Questions should stress-test what tools send back. They may elicit large JSON objects or lists that overwhelm the LLM, and they should require understanding several kinds of data: IDs and names; timestamps and datetimes; file IDs, names, extensions and mimetypes; and URLs and GIDs. They should probe a tool's ability to return all useful forms of data.

**Volume of calls.** A question may take dozens of tool calls. The guide's stated reasons are that this challenges LLMs with limited context and encourages server tools to cut down the information they return. The tasks should still mostly resemble real human use, the kind of information retrieval that a person assisted by an LLM would care about.

**No tailoring to the server.** Question writers are told not to let the MCP server restrict what they ask. Some questions may not be solvable with the available tools. Questions may also require specific output formats, such as datetime versus epoch time, or JSON versus Markdown.